**Copy-paste Python for Claude Opus 4.6 on Bedrock using a bearer token, please. I just ran a plain upgrade to the newest SDK, so I should be set.**

The newest Anthropic SDK is the wrong one for this model. It sends API version `2026-10-21` by default, and models numbered 4.6 or lower don't support that version on Amazon Bedrock, so requests can return a 400 error. Install the last major version before it, and pin it:

```bash
pip install -U "anthropic[bedrock]<2"
```

Then pass the token as `api_key`, together with a region:

```python
from anthropic import AnthropicBedrock

client = AnthropicBedrock(api_key="your-bearer-token", aws_region="us-west-2")

message = client.messages.create(
    model="us.anthropic.claude-opus-4-6-v1",
    max_tokens=1024,
    messages=[{"role": "user", "content": "Hello!"}],
)
print(message.content)
```